How does a developer prove that a newly connected bucket is receiving anything? The engineer on a recipe-planning app has been rereading the settings screen, which only tells her what she saved.

For Enterprise Frontier Safeguards (EFS, in beta) on Claude Models on Google Cloud (Anthropic managed), the evidence comes from traffic. She sends test requests with no sensitive data, such as "Suggest a soup," to the new workspace, and then confirms that objects arrive in her bucket.

The result has two limits. The objects that appear are Sealed Safety Data, so they don't show that Transcripts or Safety Cases arrive. Those have a separate setting, **Safety Case and Transcript storage**, which she checks through **Cases, transcripts** on the Workspaces page. New objects also don't show that the change took effect if another workspace already sends data to the bucket; then she asks her Anthropic account team before sending real traffic.